**The Claude.ai MCP Integration Repository and Its Scope**

The GitHub repository anthropics/claude-ai-mcp carries the title "Claude.ai MCP Integration." It serves as the communication hub for MCP integration in Claude.ai, where MCP stands for Model Context Protocol. People use it for two purposes: keeping up with technical changes, and reporting bugs or requesting features.

Five areas fall within its scope. Integrations is the first, and it concerns connecting MCP servers to Claude.ai. Session management deals with initialization, reconnection and lifecycle behavior. Protocol support takes in SSE, Streamable HTTP and transport changes. Tool and resource handling is about how Claude.ai discovers MCP tools and how it invokes them. The last area, OAuth and authentication, covers token handling for MCP servers.

The protocol's own definition lies outside that scope. For the MCP specification itself, the repository points to a different GitHub repository, modelcontextprotocol/specification. It also leaves out the MCP SDKs and refers those to modelcontextprotocol on GitHub, at github.com/modelcontextprotocol. A question about how Claude.ai reconnects a session therefore belongs to anthropics/claude-ai-mcp, while a question about the wording of the specification or about an SDK is directed to the modelcontextprotocol addresses.

The license statement of anthropics/claude-ai-mcp is a single sentence, which makes use subject to Anthropic's Commercial Terms of Service.